**Q: My cash report has a table and a chart. What happens to them if Anthropic's small-business plugin sends it to Canva?**

The table changes shape and the chart is dropped. According to the plugin's artifact style guide, a Canva Doc takes only headings, paragraphs, bold, italics and lists. So when the owner's output preference is `canva`, the plugin's skills turn each table into a list with one line per row. Charts, images and links are left out of the doc altogether. A ten-row table in your cash report would arrive as a ten-line list, and the chart would not appear in the Canva version.